**Update Federation Issuer**

Update Federation Issuer is the Claude API operation for changing an existing federation issuer. It uses the POST method on the issuer's own path, where `{federation_issuer_id}` identifies the issuer to change.

```
POST /v1/organizations/federation_issuers/{federation_issuer_id}
```

The path matches the one used by Get Federation Issuer, and only the method differs: GET retrieves the issuer and POST updates it. An OAuth access token with the `org:admin` scope is required, and Admin API keys are not accepted.